Four kinds of data should be recorded for each interaction that users have with AI during a pilot: how much time they spent, which features they accessed, which tasks they completed, and what error rates they encountered. The tool for collecting them is usage analytics covering every AI interaction. Anthropic recommends deploying such analytics in "Step 1: Lay the foundation," a chapter of its Enterprise AI Transformation Guide.